**Catching regressions left by an earlier session**

A regression introduced in a previous session can slip past a review that looks only at code. Checks performed in a browser find these problems. For that reason, an agent whose work spans several sessions should verify the whole flow when each new session begins, in addition to verifying after it implements something. This practice of opening every session with end-to-end verification is recommended for long-running agents built with the computer use tool on the Claude API.